Claude Code's keep-or-remove prompt also covers a worktree that has a different branch checked out. Each worktree Claude creates with git is a separate working directory with its own branch. If, when you exit an interactive session, the worktree is on some other branch that has commits past the worktree's starting commit, Claude asks whether to keep or remove the worktree. The other branch and its commits survive either answer. Removing deletes the worktree directory and the worktree's own branch, the one Claude created along with it.